**Q: I picked "don't ask again" in Claude Code, it worked all afternoon, and the next session the same prompt was back. I thought that choice was permanent?**

There are two cases where it isn't. Claude Code 2.1.323 (November 12, 2026) changed "don't ask again" so that the allow rule it creates lasts for the current session only, and isn't saved, when either of these is true:

- The rule looks like it holds a secret.
- The rule would be saved to a `settings.local.json` file that git tracks.

Look at the command you approved for anything resembling a secret, and check whether your repository tracks `settings.local.json`. Either one explains why the rule ended with the session.